Four is the highest fit rating a prospect can receive when it matches a counter-pattern in the business owner's customer profile, however good the company looks otherwise. Suppose the profile records that "under 10 employees churns": a company of that size is then held at or below 4 on the 0 to 10 fit scale. The cap applies only when the profile contains such a counter-pattern, and it comes from the scoring guide for lead-finder, a skill in Anthropic's Small Business plugin.